**Why do people tell me to add `fallbacks` to every Claude Fable 5.2 request? My prompts worked fine in testing without it.**

The parameter only matters when Claude refuses a request, so a test run without refusals won't show the difference. A refusal fallback passes a refused request on to another model, and it is opt-in on the Claude API. If you haven't opted in, the refused request simply stops and no other model picks it up.

For that reason, new code for Claude Fable 5.2 (`claude-fable-5-2`) should carry the server-side `fallbacks` parameter by default. It is a beta feature: it goes on the beta messages call with the header `server-side-fallback-2026-07-01`, and the fallback model is `claude-opus-4-8`. In the PHP SDK, that call is `$client->beta->messages->create()`.